An overloaded (529) request in Claude Code, Anthropic's agentic coding tool, is retried with a backoff that starts from a base delay. Someone who wants that base delay to be longer has had a setting for it since version 2.1.292. It takes the form of an environment variable named `CLAUDE_CODE_OVERLOADED_RETRY_BASE_DELAY_MS`.